**Kept turns: two ways they arise**

A kept turn is any turn positioned after a compaction block, the summary block returned by Claude API compaction (beta header `compact-2026-09-04`). There are two origins. Some are recent turns that you chose to leave out of the compaction request. Others arrived during background compaction, while the API was still writing the summary. Kept turns raise a validity question only when you also send thinking blocks back to a model with preserved thinking, for example `claude-mythos-5-2`. The same question applies to turns you keep after a summary of your own or after a cut.